The head of talent at an asset manager is drafting next year's staffing plan and suspects that the old job descriptions no longer fit a workplace where people and AI agents share tasks. Anthropic's guide "The AI investment firm" covers this under the practice "redesign roles for human-agent work." It reports that leading firms expand existing roles and also add new ones, giving skill authors, eval owners, and agent operators as examples. Skills are sets of instructions that Claude follows much like an employee would, and evals are scored tests of an agent built from the team's real work. These firms also rethink how junior staff learn the job. His plan would then cover three items: widened current roles, new positions, and a revised path for juniors to learn.